**I log token counts from the cancel response of each Claude dream. Those are the final numbers, right, since the job is stopped?**

They may not be. After a request to `POST /v1/dreams/{dream_id}/cancel` returns, the dream's `usage` can keep changing. A dream is the Claude API's asynchronous job for reorganizing a memory store, and its `usage` object reports `input_tokens`, `output_tokens`, `cache_creation_input_tokens` and `cache_read_input_tokens`. What you see in the cancel response is a snapshot from that moment, even when `status` already reads `canceled`. If your logs treat those counts as the dream's total, they can end up differing from the later values. Keep in mind as well that the Dreams API is in research preview and its response shapes may change.